A QA lead doubts her team's plan to let a model grade their documentation bot. She fears that it will wave through replies that sound right but get only half the facts.

The recorded end-to-end evaluation in the Claude Cookbook's retrieval augmented generation guide (July 2, 2024) shows how such cases were handled. The judge, Claude 3.5 Sonnet, compared each generated answer with a reference answer and gave a true or false verdict. It marked a partly right answer as incorrect when a critical item was omitted or a different one was substituted.

One answer listed "type" and "text" as the required fields, while the reference required "index" and "delta", with type and text nested inside "delta". The judge noted what the answer got right and still rejected it, citing the missing "index" field and the misread structure. She can seed her own test set with similar half-right replies.